# The practice profile of the employment-legal plugin

The `employment-legal` plugin in the GitHub repository anthropics/claude-for-legal stores a team's employment practice settings in a practice profile. When a user runs `/employment-legal:customize`, the skill directs Claude to present that profile as a map of ten groups, each with a one-line summary of its current value.

The first group, company / who you are, holds the name, industry, practice setting and jurisdictions. The jurisdictional footprint records the states and countries where employees work, whether the employer is single-state or multi-state, and any upcoming expansion; the plugin's state-specific supplement logic runs off it. Risk posture takes one of three values, conservative, middle or aggressive, and determines how termination risk, restrictive covenant enforceability and leave accommodation are flagged.

Two groups configure the review workflows. Hiring review contains the offer letter template, the restrictive covenants posture, the background check vendor and the standard at-will language. Termination review contains the severance framework, release language, final pay timing rules for each state and the high-risk flags.

The remaining five groups describe the team and its tools. People names the HR partners, the people team lead, outside counsel, the escalation chain and the investigation sponsor. Handbook gives the handbook's file path, the approach to state supplements and the review cadence. Investigation preferences set privileged labeling, the interview protocol and summary templates for particular audiences. Workflow covers matter workspaces, leave tracker cadence and expansion project paths. Integrations reports the status of HRIS, Slack and document storage, along with fallbacks.